# Single-shot or streaming input: choosing how to send prompts in the Claude Agent SDK

The Claude Agent SDK accepts input in two ways. The right one depends on whether your application has more to say after the first prompt.

**Single-shot** means passing one prompt string to `query()`. Claude answers it and the call ends.

**Streaming input** keeps the session open, so your application can send more than one message while the session runs.

## Questions that settle the choice

1. **Is the work one self-contained task?** Use single-shot. A serverless function that handles a single task is the typical fit.
2. **Does the application hold a conversation with Claude?** Use streaming input. A chat interface is the typical fit.
3. **Will a message carry an image?** Use streaming input, which lets you attach images to a message.
4. **Might the user need to stop Claude partway?** Use streaming input, which lets you interrupt a response and redirect Claude.
5. **Does the model or the permission mode have to change while the session runs?** Use streaming input.
6. **Is there a follow-up after a single-shot call has finished?** That call has ended, so start a new call that resumes the session.

## A common mix-up

The word "streaming" names two different things in the Agent SDK. Streaming input concerns the messages your application sends to Claude. Displaying Claude's answer while it is being generated is a separate topic, called streaming responses in real time. If your goal is to show text as Claude produces it, that second topic is the one to look up. If your goal is to send a second or third message into a session that is still running, you want streaming input.